A dedicated administration shell is where the `ant` CLI commands for an `org:admin` sign-in to a Claude Console organization should run, because they modify environment variables. They unset `ANTHROPIC_API_KEY` and export `ANTHROPIC_AUTH_TOKEN`, and both edits affect only the shell that ran them. Closing that shell reverses them. If you would rather keep it open, unset `ANTHROPIC_AUTH_TOKEN`, then set `ANTHROPIC_API_KEY` once more if you use it.